Store managers at a pharmacy chain have long kept their chats bundled in claude.ai projects. A developer building a regional spend breakdown collected browser bookmarks from the managers, intending to take each project's identifier from the address.

For these projects the bookmarks hold the wrong identifier. A project that bundles chats is a classic project. Its ID starts with `claude_proj_`, as in `claude_proj_01KGp4eZNug9ri4kE35RSppq`, and differs from the ID in its claude.ai URL. Project tags, the Claude Enterprise labels that group usage and cost in reports, are set through the Admin API (beta) with the `claude_proj_` ID.

Three places supply it: a CSV export in claude.ai, the Analytics API and the Compliance API. For the Analytics API, the Enterprise Admin API key needs the `read:analytics` scope, which has to be requested up front because scopes can't be added to a key later.